**Using a retrieved Claude Tag domain entry as an update body**

The object that `GET /domains/{domain_id}` returns for a Bundle's allow or block entry isn't meant to be posted back whole. It includes an ID, timestamps, a type, and a CEL (Common Expression Language) condition that the Claude Tag API has no way to set. Before calling `POST /domains/{domain_id}`, reduce it to two top-level fields, `match` and `action`, and then remove one nested field, `match.condition`. Only Claude Enterprise organizations have access to this API, which is in beta.